A routing rule that covers the user and a seat tier with one or more models enabled are the account prerequisites for using Claude inside Excel, Word, and PowerPoint at an agency. Arranging them falls to the agency's Claude for Government administrators. They are required because the account a user signs in to from the Office add-in is their Claude for Government account. The add-in is Claude for Microsoft 365, which Claude for Government offers in early access.